The README of clinical-note-extract, a skill in Anthropic's experimental Claude for Healthcare plugin, calls it "the extraction primitive" underneath five kinds of work: care-gap detection, adverse-event surveillance, trial-eligibility screening, prior-auth evidence assembly and registry abstraction. The skill itself pulls schema-defined variables out of clinical notes with their source spans. The plugin is not validated for clinical use, and patient-care or coverage decisions should not rest on it without qualified human review.